Wanting a runbook for support staff, the maintainer of a museum audio-guide generator lists the client errors seen when renewing each museum's Claude credentials. The draft says to reconnect the museum every time, which is unnecessary.

For a token refresh in Linked billing, within the Claude Platform OAuth beta, a `4xx` other than `429` or `invalid_grant` revokes nothing. The cause gets fixed and the same refresh token is sent again.

| Error | Where to look |
| --- | --- |
| `unauthorized_client` | `error_description` usually names the cause, such as a missing default workspace or `offline_access` no longer on the app |
| `invalid_client` | The client assertion, the JWT that authenticates the app, failed |
| `invalid_scope` | The request sent a `scope` parameter, or `billing:attribution` is no longer on the app |
| Others, such as `invalid_request` | Correct the request |

One exception: after the operator service account is changed or archived, resending can't clear `unauthorized_client`.